# Decision guide: conclude, raise or come back in math-proof's siege skill

The judge in `/math-proof:siege`, a skill of the math-proof plugin for Claude Code, works toward a goal recorded in its ledger with the tag [GOAL]. Concluding ends the rounds and is signalled by a DONE file. Raising replaces a proved goal with a more significant statement. A wave is one round's set of worker queries.

**Has the ledger qualified before round MIN_ROUNDS?** Qualifying means a settled [GOAL] line and two PROVED [AUDIT] certifications. The judge then picks one of two moves in that step: conclude, or raise the goal and compose a wave for the new statement. Further waves run only to reach MIN_ROUNDS, or to polish, are ruled out, because polishing belongs to the proof-writing steps.

**Is the goal established and a stronger one in view?** The judge can raise without waiting for the audits. It cannot also conclude in that step, and it writes no DONE file, since a wave settles a raised goal and concluding does not.

**Was the goal raised earlier without yielding?** From round MIN_ROUNDS on, the judge may fall back. It re-states the goal already proved as the newest [GOAL] line and concludes on it.

**How many rounds remain?** The brief's `{HORIZON}` text answers this near the end. At round MAX_ROUNDS−1 it warns that at most one further round can follow. At round MAX_ROUNDS it reads: "So this is the final round: whatever its queries return goes straight to the proof-writing steps, with no further round to act on it." In that final round, a judge holding an unyielding raised goal is instructed to come back to the proved one instead of letting the rounds simply run out.